Grace leads developer tooling at a games studio where engineers use Claude Code. She wants the organization's centrally controlled Claude Code configuration handled by the same Go automation that does her other admin work.

The feature that fits is Claude Code managed settings in the Admin API. The Anthropic Go SDK (anthropic-sdk-go) added it in version 2.12.0, released on 2026-11-19, so Grace's automation needs that version or later. Version 2.12.0 also added the `sandbox_egress_restricted` error to Admin API plugin methods. That error was not new to the SDK: version 2.8.0, released on 2026-11-09, had added it to Admin API write methods. If her automation calls plugin methods too, its error handling should cover `sandbox_egress_restricted` there as well.